**New to this: we ingest Claude activity events into our security log platform. How do I connect an event to the same person's sign-ins from other systems?**

Join on the actor and time fields. The Compliance API's Activity Feed returns `Activity` records, and five of their fields serve as join keys for a SIEM (security information and event management system):

- `actor.user_id`
- `actor.email_address`
- `actor.ip_address`
- `actor.user_agent`
- `created_at`

The first two identify the user, the next two describe where the request came from and with what client, and `created_at` places the event in time. Map these five to the matching columns in your SIEM when you ingest the records, and your correlation rules can use them directly.